`ArtifactDeleteResponse` is the object that Anthropic's Compliance API returns for deleting a Code Artifact. Its `type` field is the constant string `"code_artifact_deleted"`, which confirms deletion. Its `code_artifact_id` field is a string holding the ID of the Artifact that was deleted. A third field, `id`, is deprecated in favor of `code_artifact_id` and always has the same value.

```
type: "code_artifact_deleted"
code_artifact_id: string
id: string
```